**How Managed Agents is organized in the Anthropic C# SDK**

Claude Managed Agents works with three main resources. An *agent* holds a name, a model, a system prompt and tools. An *environment* holds configuration such as network access. A *session* pairs one agent with one environment.

The C# SDK places the methods for these resources under `client.Beta`, as `client.Beta.Agents`, `client.Beta.Environments` and `client.Beta.Sessions`. The feature needs a beta header, and these methods attach it themselves, so application code never sets it by hand.

Types follow the same layout. Each resource has a namespace named after it, so the types for `client.Beta.Vaults` are in `Anthropic.Models.Beta.Vaults`. A file that works with agents, environments and sessions starts with these directives:

```csharp
using Anthropic.Models.Beta.Agents;
using Anthropic.Models.Beta.Environments;
using Anthropic.Models.Beta.Sessions;
```

When a binding is unfamiliar, look it up in the SDK repository. Do not guess its name.

Agents are persistent. One is created a single time, and later code refers to it by its ID. That shapes how a project is laid out: the recommended approach keeps agent and environment definitions in version-controlled files and syncs them with the `ant apply` command. A team that has to create them from C# should run that code during setup and store the IDs that come back. The code that starts sessions then reads those stored IDs and passes them as `Agent` and `EnvironmentID` to `client.Beta.Sessions.Create`.